**Q: How can I tell whether my Agent Skill is helping, or whether the agent would have done just as well on its own?**

Run every test case twice. One run uses the skill, and the other runs without it. That pairing is the core pattern of Agent Skills evals (structured tests of a skill's output), and the second run gives you a baseline to compare against.

The baseline does not have to be "no skill". It can also be a previous version of the skill, which is the comparison to use when you are improving one that already exists. Either way, each test case produces two results from the same prompt, and you judge the skill by how they differ.